**A conversation about fetching Claude Managed Agents events from a scheduled script**

Two engineers were discussing a curl-based client for Claude Managed Agents, which is in beta.

**Ines:** My script wakes up, checks on a session and exits. Do I have to hold a stream open?

**Tomas:** No. Over raw HTTP there are two ways to read a session's events. One is the server-sent events (SSE) stream at `https://api.anthropic.com/v1/sessions/$SESSION_ID/events/stream`, which you open with `curl -N`. The other is polling, a GET on the same address without `/stream`.

**Ines:** That second address is where I POST my messages.

**Tomas:** It handles both directions. A POST to `/v1/sessions/$SESSION_ID/events` with an `events` array puts your client events into the session. A GET on it retrieves the session's events. The HTTP method decides which one you get.

**Ines:** Show me the read.

```bash
HEADERS=(
  -H "Content-Type: application/json"
  -H "x-api-key: $ANTHROPIC_API_KEY"
  -H "anthropic-version: 2026-10-21"
  -H "anthropic-beta: managed-agents-2026-04-01"
)

curl https://api.anthropic.com/v1/sessions/$SESSION_ID/events \
  "${HEADERS[@]}"
```

**Ines:** And if the events don't fit in one response?

**Tomas:** Polled events are paginated. You ask for the next page with a `page` query parameter on the same GET:

```bash
curl "https://api.anthropic.com/v1/sessions/$SESSION_ID/events?page=page_abc123" \
  "${HEADERS[@]}"
```

**Ines:** So `page_abc123` is a placeholder for the page value, and everything else about the request stays the same, headers included.

**Tomas:** Yes. The paged request differs from the first only in its query string, and the URL is written inside double quotes.